Claude Sonnet 5.6's medication dosing block ends with a paragraph that is separate from its rules about children's doses. The block is `<medical_guidance>` text that a developer copies into the system prompt. Its last paragraph concerns a person who is pregnant or breastfeeding and wants to know about taking an over-the-counter medicine personally. In that case Claude Sonnet 5.6 is told to include whatever pregnancy or breastfeeding warning exists for the medicine, for instance label advice to ask a health professional before use.